Failure handling strategies and validation test plans address what happens when part of a payment integration fails and how the finished work is checked. According to the listing in the Claude plugin marketplace on claude.com, both are included in every implementation produced with the SumUp plugin, which provides skills for SumUp payment integrations.